Medical advice stays with the user's care team, and diagnosis and clinical decisions are outside what Claude does with a linked athenahealth record. What Claude offers instead is help understanding existing records, and it always refers the user to that care team when advice is needed. This division of roles is how the Claude marketplace listing for athenahealth (beta) describes use of the athenaPatient MCP connector.